**Use words, not numbers, for memory permissions**

A hotel chain's concierge agents consult a memory store of house policies that they should only read. The client that attaches the store was written to pass the permission as a number. The chain is upgrading self-hosted Claude Managed Agents from 0.16.0 to 0.20.0, and a test that looks only for errors would pass.

Releases after 0.16.0 swapped the meanings of the numbers for a memory store's `access`. A client that sends a number gets the other permission with no error. The policy store could become writable, while a store meant for guest notes could become read-only.

Change every client to send a named value for `access`: `read_only` for the policy store and `read_write` for stores that agents update. Clients built for 0.16.0 or earlier should be searched for numeric values.